**Telling Claude not to repeat an unanswered MCP call**

In a non-interactive Claude Code session, an MCP server may ask for input through an elicitation and receive nothing before the tool call runs out of time. Since release 2.1.310 on October 23, 2026, Claude has been informed in that situation that the answer never arrived and instructed not to make the call again. The message is carried by the MCP tool call's timeout error.